# Worked example: auditing beta headers in a project that uses the Anthropic SDK for Rust

A beta header value opts a request in to a beta feature. Suppose a Rust project upgrading to version 0.5.0 of the SDK sends `prompt-caching-2024-07-31`, `pdfs-2024-09-25`, `files-api-2025-04-14` and an older MCP (Model Context Protocol) beta header, and the team also wants to continue responses that stop at a limit.

**Delete two values.** Version 0.2.0 (2026-12-16) removed deprecated beta header values as a breaking change. `prompt-caching-2024-07-31` and `pdfs-2024-09-25` are on the list to delete from requests. The rest of that list is `message-batches-2024-09-24`, `token-counting-2024-11-01`, `token-efficient-tools-2025-02-19`, `extended-cache-ttl-2025-04-11`, `cache-diagnosis-2026-04-07` and `ce-user-management-2026-07-13`.

**Keep one as a string.** `files-api-2025-04-14` selects the beta response shapes, so the project passes it as a string until the team has followed the Files API migration guide. `skills-2025-10-02` gets the same treatment until the Skills migration guide has been followed.

**Replace the MCP value.** Version 0.3.0 (2026-12-18) added images in MCP tool results. The project sends `mcp-client-2026-11-21` in place of its earlier MCP beta header. Because `mcp_tool_result` content items in the beta types are text or image blocks, its text-only loop now has to check the type of every item.

**Add one value.** Resumption arrived in version 0.5.0 (2026-12-22). The project sends `resumption-2026-10-08` and enables `resumption`.

After the audit, the project uses `files-api-2025-04-14`, `mcp-client-2026-11-21` and `resumption-2026-10-08`.